A site reliability engineer hosts an internal copy of the file that gives Claude Desktop on 3P (third-party) its model names and descriptions. He reworded a few descriptions, signed the file with his own key, and put it behind a short redirecting link. The picker never updated.

His setup breaks the rules of `modelCatalogUrl` (since version 2.110.0, not available in the Admin Console), the key that points the app at a mirror of Anthropic's model catalog:

- The app refuses an edited or re-signed copy and keeps its last good one.
- The URL should use `https://`, and the app does not follow redirects.
- An invalid value turns the catalog fetch off, with no fallback to `downloads.claude.ai`.

The fix is to mirror Anthropic's catalog and its signature file unchanged, then give the direct address:

```json
{"modelCatalogUrl": "https://files.example.com/model-catalog/catalog.json"}
```

For a custom picker name, `labelOverride` in an `inferenceModels` entry is the attribute to use.